Role after role gets added to the service account of an esports tournament recap bot, and the response from Claude Models on Google Cloud (Anthropic managed) never changes: a 403 saying `Permission 'UNKNOWN' denied`. The developer is about to ask an administrator for even broader access.

Broader access will not help. Google Cloud checks every request before passing it to Anthropic, and this particular message means that Google Cloud doesn't offer the route being requested. No IAM role fixes it. The thing to inspect is the request's path, so the developer should log the full URL and find out which route the bot is calling.

Other 403s on this platform are handled differently. For those, check that `claude.googleapis.com` is enabled on the project and that the caller's IAM role allows the request.